Adaptive thinking lets a Claude model decide how much to think, steered by effort, and all four models in the current lineup use it. For Claude Fable 5.2, Claude Opus 5.6 and Claude Sonnet 5.6 it is always on. Claude Haiku 5.5 uses adaptive thinking too, though it is not marked as always on. The legacy Claude Haiku 4.5 stands apart with extended thinking, the manual `budget_tokens` mode of earlier models.